An Owner who applies the HIPAA configuration to a Claude Enterprise organization should know that one Claude Code setting is left untouched by that step: the switch for fast mode, a research preview feature. It lives in **Organization settings > Claude Code** and is off until an Owner enables it. Members can use fast mode once it is on, but it is marked Not covered under the Business Associate Agreement (BAA), even in local Claude Code sessions that the configuration otherwise brings under the BAA. Members must keep protected health information (PHI) away from it.